After a library catalog assistant changed its model string from `claude-opus-4-7` to `claude-opus-4-8`, its logs stopped showing `"priority"` as the assigned tier. The vendor's reserved capacity had been bought for Claude Opus 4.7 alone.

That reservation is a Priority Tier commitment on the Claude API, which has requests prioritized over other traffic. One of its terms is a specific model version. Claude Opus 4.8 supports service tiers, but this vendor's commitment names Claude Opus 4.7, so the calls meant to use it should request that version. With the Python SDK:

```python
client = anthropic.Anthropic()

message = client.messages.create(
    model="claude-opus-4-7",
    max_tokens=1024,
    messages=[{"role": "user", "content": "Suggest novels about lighthouses."}],
    service_tier="auto",
)
print(message.usage.service_tier)
```

The printed value shows the tier assigned to the request. Buying a new commitment for the newer model is not an option, since service tiers are legacy and commitments are no longer for sale.